Farah builds a tutoring app and wants to see how Claude works through a hard problem, while keeping a handle on how much reasoning it does. Her colleague Ben has an agent that calls several tools in a row, and he cannot tell why it chose each step.

Extended thinking fits both cases, and the Claude Cookbook at platform.claude.com/cookbook has two recipes on it from February 2025. Farah should start with "Extended thinking", which uses Claude's extended thinking for transparent step-by-step reasoning with budget management. Ben's recipe is "Extended thinking with tool use", which combines extended thinking with tools for transparent reasoning during multi-step workflows. Both are listed under Thinking, and the second also appears under Tools, so the presence of tool calls is what separates the two.